**Q: What should I check on my side when Claude Tag keeps reporting `upstream request failed` for our API?**

That HTTP 502 reason means Claude got no answer from the gateway or API it called through federated agent access. Confirm each of these for the host:

* Its host name resolves in public DNS to a public IP address.
* Its TLS certificate hasn't expired, matches the host name, and comes from a public certificate authority.
* The service is running and accepts traffic from Anthropic.

A request can arrive even when Claude gets no answer, so for one that changes data, look at your logs before asking Claude to send it again.